**Pre-launch checklist: a capped multiagent job on Claude Managed Agents**

Work through these items before creating a session in which one agent delegates to a roster of other agents under a spend ceiling.

1. **The budget is in the create call.** `budget` is optional, but creation is the only time to set it. A later attempt to add one to an unbudgeted session returns a 400.

2. **The object has the right shape.** In the Python SDK, a $40.00 ceiling looks like this:

```python
session = client.beta.sessions.create(
    agent=AGENT_ID,
    environment_id=ENVIRONMENT_ID,
    budget={
        "type": "limit",
        "max_list_cost": {"amount": "4000", "currency": "USD"},
    },
)
```

   `"limit"` is the only value of `type`. `currency` is an uppercase ISO-4217 code, and only `USD` is supported. `amount` is in cents, written as an integer string.

3. **Every model has a list price.** Check the session's agent, each roster agent and the advisor's model. If any of them uses a model with no list price, the budgeted create fails with a 400.

4. **The cap is sized for all threads together.** One budget is shared across the session, and per-thread caps do not exist. Each thread's consumption is priced at its own served model, and threads pause independently.

5. **The amount is estimated at list prices.** The cap is compared with list cost, the session's consumption at public list rates. A negotiated discount does not postpone the pause: the session stops when the list-price total reaches $40.00, and the billed spend may be lower.

6. **The client still answers tool asks near the cap.** With one thread at `requires_action` and another at `budget_reached`, the session reports `requires_action`, because a pending ask outranks the cap. Answer it as usual; events that settle work in progress are not blocked.